**Proving that a new output filter works**

Before sharing her token-masking script with teammates, Ingrid, a QA lead, wants evidence from a real session that Claude sees the masked text.

The script is a `PostToolUse` hook matching `REPL`, the tool that runs JavaScript in Code Mode. Code Mode is an experimental Claude Code feature, off by default, in which Claude writes code that makes tool calls. Testing the hook takes one file and one prompt.

Ingrid creates a file containing a value that her hook redacts, for example `notes.txt` with the line `deploy token: abc123`. She starts a Code Mode session and asks Claude to read and quote the file. She types the path without `@`, writing `notes.txt` plainly. Finally, she checks Claude's reply: it should show her replacement text, such as `deploy token: REDACTED`, in place of the original value.